A startup builds a recipe app and a meal-planning app, and both call Claude from one Claude Console organization. The backend developer wants to know what each app costs and has heard of a report that groups spend by project and cost code.

That report doesn't apply here. Usage and cost reports by claude.ai project and project tag (a label such as `cost_code` placed on a project) are a beta feature only for Claude Enterprise organizations. A Claude Console organization has a different breakdown: cost by workspace, also through the Usage and Cost Analytics API.

The type of organization therefore decides the approach. The startup breaks its cost down by workspace. A company on Claude Enterprise whose departments work in claude.ai projects can instead group by `claude_project_id`, by `tags.claude_project[cost_code]`, or by both.